A laundromat app's Go backend checks which machines are idle when Claude asks, then pastes the answer into an ordinary chat message such as "Lookup said: 3 free". Nothing in that text ties the answer to the call that requested it.

The Claude API has a `tool_result` block for this, and the Anthropic Go SDK builds it with `anthropic.NewToolResultBlock(id, content, isError)`. The `id` is the `ID` of the `tool_use` block being answered. `anthropic.NewUserMessage(blocks...)` then wraps the blocks as a user turn:

```go
toolResults = append(toolResults,
    anthropic.NewToolResultBlock(block.ID, "3 free", false))

// after every tool call has been handled
messages = append(messages, anthropic.NewUserMessage(toolResults...))
```

`NewUserMessage` is variadic, so all results go in one turn. In a manual loop, if `toolResults` is empty, break out instead of sending an empty user message.